Couples using a wedding-planning app chat with Claude about venues, and Claude sometimes needs a price that only the app's backend can look up. The developer wants one saved definition of the planner, many conversations built on it, and live progress on screen.

Two objects in Claude Managed Agents (beta) cover this. The **Agent** is a persisted config holding the model, system prompt, tools, MCP servers and skills. A **Session** is a run that references that config. The developer creates the planner as an Agent, then starts a Session for each couple.

Traffic on a session flows both ways. The session streams events back, which the app can use to show progress. The app sends two kinds of input in: user messages, such as a couple's next question, and tool results, such as the venue price that its backend fetched.